**Skills and architecture of the Zoom Recording Download Pipeline**

The Recording Download Pipeline, a use case in the partner-built Zoom plugin in anthropics/knowledge-work-plugins, lists two skills as needed. The `webhooks` skill covers receiving recording events, and the `zoom-rest-api` skill covers downloading the recordings. Its architecture has three stages in a line: Zoom cloud recording comes first, a webhook handler sits in the middle, and your own storage, such as S3 or GCS (Google Cloud Storage), is the destination.